**Owner vs. Primary Owner in Claude for Government: I assumed only the Primary Owner could manage seats and people. True?**

That assumption is wrong. An Owner in Claude for Government can manage the organization's users, seats, and settings. Primary Owner is the same role as Owner with a few additional safeguards, so seat and user management is open to both.

The line that matters for administration falls between those two roles and the third one, User, which can use Claude but administers nothing. You can see which role you hold in the Role field on the Account tab. Being an owner doesn't come with a seat, because administrative access and Claude usage are granted separately.